**On-call checklist for an Inference hooks security server**

You run the AI security server that returns allow or deny verdicts for a Claude Enterprise organization's Inference hooks, and users report trouble. Open the endpoint health area of the Inference hooks settings page and work down this list.

- **Read Endpoint status.** It is Healthy, Tripped, Not enforcing, or, before an endpoint is saved, Not configured.
- **Check Circuit breaker tripped.** It shows when the breaker last tripped, if it has. A trip stops Anthropic from contacting your server for inspections, and the **Failure handling** choice applies instead.
- **Read Failures per minute.** This averages webhook failures over the last 2 minutes. It includes network and DNS errors that never trip the breaker, so a high number beside an empty trip field is possible.
- **Copy Recent errors soon.** Only the 10 latest failures are kept, and the list clears an hour after the last one. Each entry has a time, an error type and a category: `webhook_error` for your endpoint or the connection, `relay_error` for Anthropic's systems. Request content and the endpoint URL never appear.
- **Look for the four types that count toward the breaker:** `DlpWebhookTimeoutError` (no verdict within your timeout), `DlpWebhookStatusError` (a status other than 200, redirects included), `DlpWebhookResponseError` (200 with an invalid verdict or a body over 64 KiB) and `DlpWebhookDisallowedAddressError` (the URL's host is a private or internal IP address, an IPv6 address, or `localhost`). None of them counts in shadow mode, where a deny blocks nothing.
- **Don't close the incident on a clean panel.** It is best-effort, and shows zero failures and no errors when Anthropic can't read the counters.